**Decision Guide: Browser Automation Starting Points in Claude Quickstarts**

Anthropic's Claude Quickstarts repository offers two browser projects and a closely related desktop example. The right one depends on what you want to learn. All of them need a Claude API key, and signing up at console.anthropic.com is free if you lack one.

*Choose the Browser Use Demo if you want a full working design.* It is a complete reference implementation for browser automation. Claude uses a custom Playwright-backed browser tool to move between websites, inspect and interact with DOM elements, pull out content and complete forms.

*Choose the Browser Toolset Quickstart if you want to see the toolset's interface.* This is the minimal example of Claude's browser toolset, identified as `browser_toolset_20260801`, and it comes in Python and TypeScript. A small driver controls one Chromium tab over the Chrome DevTools Protocol (CDP). Two scripts accompany it: the first runs the driver with the tool runner, and the second exercises it with no model involved.

*Choose the Computer Toolset Quickstart if the target is a desktop and not a browser tab.* It has the same layout as the browser example but demonstrates `computer_toolset_20260801`. Its small driver handles one desktop over VNC by using the RFB protocol, with no VNC library. It is also available in Python and TypeScript, with one script for the tool runner and one that works without a model.

One warning applies to both toolset quickstarts. The README states of each that it "shows the interface and is not production code."